How does an operator know that a verified MCP tunnel artifact in Claude Enterprise is the release they meant to deploy? The signature check can't answer that by itself, as an earlier signed release gets through it too. The answer lies in where the values came from. A chart version and three `sha256:` digests (Helm chart, `tunnel-gateway`, `tunnel-client`) go into each upgrade command in place of its placeholders, and the registry is the wrong place to look them up. The right place is the MCP tunnel releases page.